An infrastructure team tightens its cleanup agent on Tuesday so that every command needs approval. An hour later, a long job that started on Monday is still running commands with no prompt. The developer confirms that the change was saved and can't see why it is ignored.

This is how Claude Managed Agents (beta) handles updates to permission policies, the settings that control which tool calls can run. A running session keeps the toolset configuration that it was created with. Updating the agent changes the policies only for sessions created afterward, so Monday's session still carries the earlier policy.

To change the policies of an existing session, update that session's tools. The team needs both steps: the agent update sets `always_ask` for future sessions, and an update to the Monday session's tools brings the same wait-for-approval policy to the job already in progress.